# Review: proposed keys for a project's Claude Code settings

A developer proposed the following keys for the project settings file and asked whether each one fits there.

```text
.claude/settings.json
  agent
  attribution.commit
  attribution.pr
  attribution.sessionUrl
  autoUpdatesChannel
  allowedHttpHookUrls
  allowManagedHooksOnly
  allowedMcpServers
  allowManagedMcpServersOnly
```

**`agent`: approved.** It goes in any settings file and starts sessions as a named subagent, using that subagent's prompt, tools and model.

**The three `attribution` sub-keys: approved, with a note.** Commits and pull requests are handled separately. `attribution.commit` changes or hides the commit trailer, while `attribution.pr` does the same for the attribution line in pull request descriptions. `attribution.sessionUrl` leaves the claude.ai session link off cloud and Remote Control commits.

**`autoUpdatesChannel`: approved.** Any settings file can hold it, and it is the key for following the stable release channel instead of latest.

**Hooks: one stays, one moves.** `allowedHttpHookUrls` limits the URLs that HTTP hooks can target and is valid here. `allowManagedHooksOnly`, which runs only the hooks the organization deploys, is managed-only. Please remove it and raise it with whoever deploys managed settings.

**MCP servers: same split.** `allowedMcpServers` allowlists the MCP servers users can add and may stay in the project file. `allowManagedMcpServersOnly` makes the managed allowlist the only one that applies, and its scope is managed settings alone.

**Outcome:** seven entries accepted, two sent to the managed deployment.